A product manager at a snack company wants to hear, in their own words, what shoppers think of a new flavor. A survey would give her counts but little explanation, and interviewing people one at a time would take weeks. She also wants to compare younger and older shoppers.

Remesh is a research platform built for structured conversations with hundreds of real participants at once. A single conversation combines open-ended responses, where people write freely, with polls and rankings, where they choose or order options. Audience segmentation means grouping participants so that groups can be compared.

For her study, she could ask an open question about first impressions, add a poll on interest, have people rank the flavor names, and look at the results by segment. Remesh also has a connector in the Claude marketplace, which requires a Remesh subscription.